**When the privilege log skill checks citations, does it go through all of them or spot-check a few?**

All of them. The privilege-log-review skill in Anthropic's claude-for-legal litigation-legal plugin works in two passes. Claude first extracts every citation (rules, cases, statutes, local orders, record cites) and reports the count: "Found [N] citations." In the second pass each one is checked against its source, with no sampling and no stopping at the first five. Coverage is then reported in this form: "Checked [N] of [M] citations. [K] could not be retrieved — verify manually. [J] confirmed. [I] flagged as potential miscitations. [H] flagged as misgrounded (cite exists but doesn't support the proposition)."